**When to use background compaction**

Background compaction means sending the Claude API's on-demand summary request (beta `compact-2026-09-04`) off to the side so no turn waits for it. It is recommended over threshold compaction (beta `compact-2026-01-12`) when two conditions hold: conversations run long enough to need compacting, and someone is waiting on every turn. There is one caution. Turns sent while the summary is being written still contain the whole history, so request the summary early enough that they fit in the model's context window.